**How the two test questions were routed**

A question about Paul Graham's early life reached the vector tool, numbered query engine 1, in the Claude Cookbook's LlamaIndex notebook from March 1, 2024, whose LLM is set to Claude Opus 5.5. A request for the document's summary reached query engine 0, the summary tool. The Python call was the same both times: the question string is passed to the `query` method of the `RouterQueryEngine`, stored here as `query_engine`. The text of the answer is then read from the returned object's `response` attribute.

```python
response = query_engine.query("What did Paul Graham do growing up?")
answer_text = response.response
```